**Can Claude connect to my Titan business email, or is that only for the big mail providers?**

Claude can connect to Titan. The Claude marketplace lists a plugin called Titan Email, which works through Titan MCP, Titan's integration that links Claude to a Titan business email account. Once it is added to Claude, four kinds of data in the account become accessible: email, calendar, tasks and contacts. The listing sums this up as "Your email, calendar, tasks, and contacts — all accessible to Claude through Titan's secure MCP integration." The plugin is added from its marketplace page with the "Add to Claude" button.